An API whose rate limits cannot carry a plant's data volume does not have to be abandoned. Bulk data can travel by scheduled export while the API continues to handle events, so both routes run side by side. Anthropic's Claude for Manufacturing plugin prescribes this split in its `custom-connector` skill, where the scheduled export is Tier 7, the last rung of the skill's access ladder.